**Q: My Claude Approvals rule for `REVIEW.md`, `CODEOWNERS` and the like has `verdict: { claude: comments, seats: 1 }`. What does that get me in practice?**

The two halves do different jobs once the policy is enforced. `claude: comments` makes Claude withhold its approval from every pull request that changes one of those protected files, the files that control how pull requests are reviewed. `seats: 1` asks for one person, and the pull request's author alone can meet it. The rule as written therefore keeps Claude from approving but doesn't require a second human.

To require someone else, exclude authors in that same rule of `.claude/approvals.yml`:

```yaml
    verdict: { claude: comments, seats: [{ count: 1, from: [humans, "!pr/authors"] }] }
```

The `"!pr/authors"` item removes the accounts that GitHub names as having written or pushed a commit or opened the pull request.